"Three hundred percent faster than what, exactly?" a skeptical finance analyst asks when a colleague forwards him a headline about an online store's development team. He wants the percentage translated into something he can count.

Sahil Lavingia, founder and CEO of the creator e-commerce platform Gumroad, gave that translation in Anthropic's case study on Gumroad's use of Claude. He reported: "Quantitatively, the team has increased our shipping pace by 300% — shipping 4 commits in the time it took to ship 1." A commit is a recorded change to a codebase. Going from one commit to four in the same span adds three, which is a 300% increase and four times the earlier pace. The figure is Lavingia's own report about Gumroad's team, so the analyst should cite it as the CEO's claim.